`TextBlock` is the Claude C# SDK content type that holds the JSON returned by a structured outputs request sent with a raw JSON schema. Structured outputs make Claude's response follow that schema. The chain `response.Content.Select(block => block.Value).OfType<TextBlock>().FirstOrDefault()` locates the first such block, and `JsonSerializer.Deserialize<JsonElement>(textBlock.Text)` parses its text. Below, `response` is the result of `client.Messages.Create`.

```csharp
if (response.Content.Select(block => block.Value).OfType<TextBlock>().FirstOrDefault() is { } textBlock)
{
    var contact = JsonSerializer.Deserialize<JsonElement>(textBlock.Text);
    Console.WriteLine(contact);
}
```